**Sending only the new turn of a conversation**

Instead of resending a whole conversation, a Claude API client can have the server keep its state and send just the latest turn's messages. The first request passes `{"type": "create"}`, and the server stores the state under that response's `id`. A follow-up passes `{"type": "continue", "previous_message_id": ...}` pointing at the earlier response. Responses look the same as usual. This stored state is a Thread, and both values go in the beta `thread` parameter.